# How to use the Office Telemetry Log when investigating Claude for M365

The Office Telemetry Log is a record on Windows client devices that can list events about Office add-ins. An administrator investigating slowdowns or failures with Claude for M365 can use it as one source of evidence, provided it was switched on before the problem occurred.

## 1. Confirm that you mean the log and not the dashboard

Two features have similar names. Microsoft documents the removal of Office Telemetry Dashboard from Microsoft 365 Apps for enterprise and no longer supports it. The log is a separate matter. In Microsoft's words, "Office Telemetry Log isn't being removed and is still available on client devices running Windows."

## 2. Turn on logging

Office has data collection disabled by default. Until you turn on the `EnableLogging` policy, the log records no events, so enable it first and then wait for the problem to recur.

## 3. Open the telemetry folder

After the policy is on, go to this location on the affected device:

```text
%localappdata%\Microsoft\Office\16.0\Telemetry
```

## 4. Look for the add-in events

Microsoft's list of telemetry log events includes two that concern add-ins:

- "Add-in used too much CPU"
- "Add-in encountered runtime error"

Compare the time of any such event with the time the user reported. To see what Claude was doing when the problem started, ask the user to select More options in the Claude pane, then Download Transcript.